**Skills, plugins, and scheduled tasks in a Claude Desktop export zip file**

A Claude Desktop export zip file for Claude for Government includes the skills you saved, the plugins you uploaded, and your scheduled tasks. Each of the three kinds imports only if your organization allows that kind. They arrive turned off, so on the new computer you turn on the ones you want.